**Can Claude's detections go straight into my code without text parsing?**

*Next step in my service expects data, and Claude writes paragraphs about where each button sits.*

Use structured outputs, the Claude API feature that makes a reply follow a schema you define. For coordinates, define something like an object that holds an `[x1, y1, x2, y2]` array for each detected element, and you receive machine-readable JSON in place of prose. The field names are your choice. One possible result:

```json
{
  "elements": [
    {"label": "Save", "box": [40, 612, 148, 650]},
    {"label": "Cancel", "box": [164, 612, 272, 650]}
  ]
}
```

Keep asking for absolute pixel coordinates in the prompt. The values still describe the image after Claude's resizing, so pre-resize or rescale.